An agent that audits spreadsheet formulas for a small accounting firm was shelved for a while. Reviving it, the developer installs `@anthropic-ai/sdk` 1.0.0 (Claude API version `2026-10-21`) and finds a broken import and a rejected setting for trimming long conversations.

Both belong to client-side compaction, the tool runner's former way of summarizing a conversation with an extra client request. The `@anthropic-ai/sdk/lib/tools/CompactionControl` module is removed, so delete that import. `compactionControl` is no longer in the tool runner's parameters type, so TypeScript reports an unknown property. The option had already stopped working in v0.129.0, where passing it threw an `AnthropicError`.

Switch to server-side compaction, a beta that summarizes inside the API:

```typescript
const runner = client.beta.messages.toolRunner({
  // ...
  betas: ["compact-2026-01-12"],
  context_management: {
    edits: [{ type: "compact_20260112", trigger: { type: "input_tokens", value: 100_000 } }]
  }
});
```

The `value` cannot be below 50,000.